**Q: My plugin needs one from our shared marketplace. Which marketplace do I configure so that Claude Code will install it, mine or the shared one?**

Configure the root marketplace, meaning the one that hosts the plugin the user is installing. In its `.claude-plugin/marketplace.json`, add the name of the target marketplace to the `allowCrossMarketplaceDependenciesOn` array:

```json
{
  "name": "your-marketplace",
  "owner": { "name": "Your Org" },
  "allowCrossMarketplaceDependenciesOn": ["your-shared-marketplace"],
  "plugins": [
    {
      "name": "deploy-kit",
      "source": "./deploy-kit",
      "dependencies": [
        { "name": "audit-logger", "marketplace": "your-shared-marketplace" }
      ]
    }
  ]
}
```

When users install `deploy-kit` from `your-marketplace`, that marketplace is the root, so its allowlist is what permits the dependency on `audit-logger` from `your-shared-marketplace`. Claude Code doesn't install cross-marketplace dependencies by default, which is why the entry is needed.